`organization_not_enrolled_in_beta` is an error code from the Claude Enterprise Admin API's beta member sign-out endpoint, `POST /v1/organizations/users/{user_id}/sign_out`. It arrives with status 400 and means that the endpoint isn't available to your organization. The endpoint also returns a plain 400 in two other cases: the request omits the `anthropic-beta` value, which the message names, or the `id` in the path doesn't start with `user_`. The required header is:

```
anthropic-beta: admin-user-sign-out-2026-10-08
```